**Stopping at the first failure while answering every browser call (Python)**

A turn from Claude's browser use tool must stop executing after one failure, yet every call still needs a result. With a Python SDK `response`, a try/except around your `dispatch` function plus a boolean achieves both. The loop keeps only `tool_use` blocks whose `toolset_name` is `"browser"`, and the boolean is the `failed` flag.

```python
def answer_batch(response, dispatch):
    results, failed = [], False
    for block in response.content:
        if block.type == "tool_use" and block.toolset_name == "browser":
            result = {"type": "tool_result", "tool_use_id": block.id, "toolset_name": "browser"}
            if failed:
                result["content"] = "Not executed: an earlier action in this turn failed."
                result["is_error"] = True
            else:
                try:
                    result["content"] = dispatch(block.name, block.input)
                except Exception as err:
                    result["content"] = f"Error: {err}"
                    result["is_error"] = True
                    failed = True
            results.append(result)
    return results
```